**Two questions to answer before calling Claude on Google Cloud**

Where are your models offered, and which project pays? A self-hosted Claude Managed Agents server with `inference.provider: vertex` takes both answers from its settings file. The first is a location of Google Cloud's Agent Platform that has the models you use, such as `us-east5`, or else `global`. It can't be left out, and it goes in `inference.region`. The second is the project that calls are made in and billed to, which goes in `inference.project_id`.